# Which scopes cover listing a Zoom user's PAC accounts

A Zoom app that lists a user's PAC accounts has three granular OAuth scopes listed for the job, according to `granular-scopes.md`, the endpoint-to-scope reference in the partner-built Zoom plugin for Claude (repository anthropics/knowledge-work-plugins). The PAC table sits under Zoom Meeting and holds a single endpoint, "List a user's PAC accounts". All three scopes start with the `pac:` prefix rather than `meeting:`, and they differ only in their suffix:

```
pac:read:list_pac_accounts:master
pac:read:list_pac_accounts:admin
pac:read:list_pac_accounts
```